"Where do these texts actually come from?" asks a law librarian whenever a colleague proposes a new research tool. This time the proposal is Legal Data Hunter, a Claude marketplace plugin for searching legal documents across 160+ jurisdictions.

Legal Data Hunter answers the provenance question by naming its suppliers. The company says it ingests, or takes in, its documents directly from official registries. Six are named in its listing: Légifrance, EUR-Lex, BOE, RIS, the Bundesgerichtshof and the European Court of Human Rights. It adds that there are 180+ more beyond those. For the librarian's evaluation note, the accurate entry is that direct ingestion from official registries is Legal Data Hunter's own statement, with six registries identified by name and the remaining 180+ given as a count.